**Claude for Outlook deletion: retries and account switch detection**

Claude for M365 retries an interrupted deletion of Claude for Outlook data. If the deletion that follows a sign-out or an account switch does not finish, it is tried again when a task pane next opens, up to five times. Detection of an account switch has a version condition: the add-in notices the switch only if the previous account was signed in on a version of the add-in that has this deletion behavior.